`read:plugins` and `write:plugins` are the two permissions that Anthropic names for an Enterprise Admin API key used with the Claude Enterprise Plugins API. The first, `read:plugins`, is for viewing plugins. The second, `write:plugins`, is for publishing, setting versions, or changing access. The organization's primary owner creates the key with these permissions in Organization settings > API.